**Hybrid Retrieval: Two Searches, One Ranked List**

Retrieval-augmented generation (RAG) answers a question by first finding relevant text chunks and then giving them to a language model. Claude Academy's "Claude with Amazon Bedrock" course teaches a hybrid form of the retrieval step, called a multi-search RAG pipeline. The user's question runs through two searches in parallel. Semantic search compares vector embeddings, so it captures meaning. Lexical search uses BM25, so it matches precise keywords. Merging the two result lists draws on both strengths and delivers more accurate results.

Each search lives in its own Python class: `VectorIndex` for semantic search and `BM25Index` for lexical search. Their APIs are nearly identical. In both, `add_document()` adds a text chunk and `search()` returns chunks together with their scores. Because of that consistency, one `Retriever` class can wrap the pair with little effort.

The `Retriever` works as a coordinator with four jobs:

1. It receives the user's question.
2. It forwards the question to both the `VectorIndex` and the `BM25Index`.
3. It collects the results from both systems.
4. It merges those results with a ranking algorithm.

Merging is the hard step. The two systems score their results by different mechanisms, so a vector score and a BM25 score cannot simply be combined directly. The pipeline uses Reciprocal Rank Fusion (RRF) instead. RRF looks at how well each document ranks across all the search systems and does not rely on any single scoring method. A chunk with a higher RRF score is more relevant, and sorting the chunks by that score, highest first, produces the final unified ranking.